**Where standing preferences live after Cowork and chat merge**

Someone who gave Claude Cowork standing directions, and whose account has moved to the combined Cowork and chat experience, should open Settings > Your Claude (Settings > Account if the older layout is showing) and review what is written there. That setting, Instructions for Claude, applies to every conversation, and it now includes what Cowork called Global instructions. This arrangement holds on Pro, Max, and Ultra accounts that the staged rollout has reached, and on Team and Enterprise plans with Chat and Cowork unified turned on.